# Archive or delete? Retiring a Claude Managed Agents memory store

Memory stores, a beta feature of Claude Managed Agents, hold memories that an agent uses across sessions. A store supports six operations: `create`, `retrieve`, `update`, `list`, `archive` and `delete`. The last two both take a store out of service, with different results.

| Question | Archive | Delete |
| --- | --- | --- |
| What happens to the store? | It becomes read-only and can't be attached to new sessions | It is removed permanently |
| What happens to its contents? | They become read-only | All memories and all versions are deleted |
| Can you undo it? | No, there is no unarchive | No |

**Choose archive** when the store should stop changing and no new session should use it, but you aren't ready to destroy it. In Python, with `client` as the API client and `store` as the store:

```python
client.beta.memory_stores.archive(store.id)
```

**Choose delete** when neither the memories nor their version history are wanted. The endpoint is `DELETE /v1/memory_stores/{memory_store_id}`. The SDK methods are `client.beta.memory_stores.delete()` in Python and `client.beta.memoryStores.delete()` in TypeScript, and the CLI command is `ant beta:memory-stores delete`.

**Choose neither** when future sessions still need to attach the store.

An archived store can look deleted, because listing the workspace's stores omits archived ones by default. Ask for them explicitly:

```python
for memory_store in client.beta.memory_stores.list(include_archived=True):
    print(memory_store.id, memory_store.name, memory_store.archived_at)
```

The flag is spelled `includeArchived` in Java and PHP, and `IncludeArchived` in C# and Go.